**I'm new to the riv2025-long-horizon-coding-agent-demo repo and keep seeing "claude-code" and "reinvent" in AWS names. Are those just defaults from some setting?**

Yes, both are defaults of CDK context variables in this archived re:Invent 2025 demo. `projectName` defaults to `claude-code` and acts as the prefix for AWS resource names. `environment` defaults to `reinvent` and is the suffix for both the stack name and the secret paths. With both defaults in place, the stack is called `claude-code-reinvent`. Either value can be overridden at deploy time using `cdk deploy -c key=value`, though the onboarding guide directs you to always deploy with `make deploy-infra`.